Claude Science (beta) has two configurations for Team and Enterprise organizations, and they differ in where it is used and where code runs. With **Chat and Cowork unified**, the recommended one, members use it on web, desktop, and mobile, and code runs in the cloud, on their computer, or on a server or cluster. With Cowork only, members use it in the Claude desktop app on Mac or Windows. Code then runs on their computer, without that computer's GPU, or on a server or cluster over SSH.